**Annotated example: a read-only look at the IP allowlist in Python**

This short program prints an organization's IP allowlist (its permitted address ranges) through the beta Claude Admin API and changes nothing.

```python
client = anthropic.Anthropic()

allowlist = client.beta.organization.ip_allowlist.retrieve()

print(f"ranges: {', '.join(allowlist.ip_ranges)}")
print(f"version: {allowlist.ip_ranges_version}")
```

**The call.** `retrieve()` sends `GET /v1/organizations/ip_allowlist`. No beta header appears in the code because the SDK supplies `anthropic-beta: admin-ip-allowlist-2026-10-22`, as the `ant` CLI also does. The endpoint requires that header and `anthropic-version` on every request, reads as well as writes.

**Where it runs.** With the allowlist on, even a read has to originate from a listed address. Consider a list of `198.51.100.0/24` and `203.0.113.0/24`. Both are IPv4, so a host that connects over IPv6 isn't covered until a range such as `2001:db8::/48` is added.

**The two printed values.** `ip_ranges` holds the entries. `ip_ranges_version` identifies this particular list and is worth keeping if a write will follow: `update()` requires both `ip_ranges` and `ip_ranges_version`, and the version comes from the read.

**The unprinted part.** The response also reports the allowlist's state. When the allowlist is on, it looks like this:

```json
"enforcement": {
  "type": "enabled",
  "admin_access": { "type": "any_address" }
}
```

When it is off, there is only a type:

```json
"enforcement": { "type": "disabled" }
```

Anyone who extends the program to write should inspect `admin_access` beforehand, to establish that a way back in exists if the first write goes wrong.